Before fixing a bug in an agent that schedules youth soccer fixtures, a volunteer developer starts writing a throwaway script to print and pretty-format everything the agent emitted. All she wants is to see what happened in one bad run.

The script is unnecessary. Claude Managed Agents includes a session viewer in the Console for inspecting and debugging sessions with no code. She reaches it from the Console sidebar: **Managed Agents**, then **Sessions**. From there she can open the session, read its transcript and look at the raw events, without parsing the event stream herself. It is the place to start debugging, ahead of any custom parser.

Access is limited: the viewer is available to Developers and Admins only. A league coordinator who holds neither role will not be able to open it.